A choir-arranging app gives its agent a custom tool named `key`, which transposes a score into another musical key. Once desktop control is added, requests to press Return start reaching the transposer.

The clash comes from routing by name alone. In the Claude API's `computer_toolset_20260801` toolset, `key` is also a member tool, meaning one of the computer use tool's actions, and a custom tool in the same request is allowed to share a member's name. The application should dispatch every `tool_use` block on the pair (`toolset_name`, `name`). A block carrying `"toolset_name": "computer"` is a desktop action, so that `key` presses keys, and the app's own `key` goes to the transposer.

The router also needs a fallback branch, since a later toolset version can add members. If Claude calls a member that the application has withheld or hasn't implemented, the application returns a `tool_result` for that block with `is_error: true`.